Nobody at the coffee roastery has edited a Claude project label in months, yet the report that splits usage by sales channel has rows with a blank channel and a few with an old one. The developer who maintains it wants to know where to look.

These labels are project tags, a beta feature of Claude Platform (beta header `ce-project-tags-2026-10-09`). A recent tag change can leave a report showing the previous value or none, but that doesn't apply here. Three other causes can explain it:

1. **The usage came before the tag.** Compare the dates of the odd rows with the date when the project was tagged.
2. **The usage has no project.** See whether the rows belong to a project at all.
3. **The project was upgraded.** Find out whether that happened to the projects in question.